According to the write-up at the top of the repo, the tests for a city bus trip-planner cover every route type evenly and are scored by comparing stop names. The planner calls the Claude API. A developer verifying the tests is tempted to copy those statements straight into her findings.

Anthropic's eval health checklist rules out that shortcut. For each check, look at the eval's actual code, config and data; the README is not the evidence to rely on.

In practice she answers each question from the artifact that decides it. For the claim about even coverage, she loads the case file and counts the categories. For the claim about scoring, she reads the grader's code. For how the runs are set up, she opens the config. Her findings record what those three things show, whether or not the README agrees.